**Q: We haven't moved to the 5.6 models. Am I right that the December 2026 change to thinking summaries leaves our older Claude models alone?**

Yes. The change that Anthropic announced on Dec 21, 2026 covers two models, Claude Opus 5.6 and Claude Sonnet 5.6. On those, thinking summaries (summaries of Claude's thinking) stopped streaming, and each one arrives all at once when its thinking block finishes. Anthropic's changelog entry states the scope directly: "Earlier models don't change." An API integration that calls an earlier Claude model sees no difference from this change, and it would meet the new behavior on switching to Claude Opus 5.6 or Claude Sonnet 5.6.